# Worked example: three ways @Claude's settings combine

Settings for @Claude, the agent that responds to an `@Claude` tag in a connected chat surface, inherit from organization to workspace to channel. The `config-guide` skill of Anthropic's claude-tag-troubleshoot plugin describes a different combining rule for each of three settings. This hypothetical setup has a workspace agent scope, a channel agent scope beneath it, and two bound identity profiles.

**Repository permissions: union.** These are set on identity profiles and let a session read, and optionally write, specific GitHub repos. Suppose the first profile permits repos A and B, and the second permits repo C. Permissions are additive across every bound profile, so the session is permitted A, B and C.

**Default source repos: first-non-empty.** These are set on agent scopes and decide which repos are auto-cloned into new sessions. Suppose the workspace agent scope lists A and B. If the channel agent scope leaves its list empty, it inherits, and new sessions clone A and B. If the channel lists only C, that value replaces the parent's list entirely, and new sessions clone C alone. A channel that wants all three has to list all three.

**Custom instructions: concatenation.** This is free text appended to Claude's system prompt. At runtime the pieces are joined in a fixed order:

```
org-level agent  →  workspace agent scope  →  channel agent scope  →  each bound profile's addendum
```

In the example, the org-level agent's text comes first, then the workspace's text, then the channel's, and the instructions addenda of the two bound profiles come last. The channel's instructions are added to the earlier text, unlike its default source repos, which replace the inherited list.